Anthropic's Claude Opus guide "Using LLMs to secure source code" (May 27, 2026) describes a team that had a 40% false positive rate while scanning a large project and investigated why. Its findings were reproducible, and the proofs of concept (PoCs) proved exploitability. The dev team that owned the code still dismissed them as false positives, because the bugs didn't fit the project's threat model. Another team's CISO summed up the model's position as having "good context of the code, but not good context of us."